**Q: Agent calls agent calls tool, all on a user's behalf. Which MCP group covers tokens and consent for that?**

The Authorization Interest Group of the Model Context Protocol (MCP) covers it under delegated and agentic access. The topic gathers use cases for situations where an MCP client acts through chains of agents or tools, and it includes on-behalf-of token exchange, access to downstream resources, audience restriction, and consent. Expect shared ground with another group: delegated access and consent for multi-agent chains overlap heavily with the agentic use cases of the Agents IG (Interest Group), which the Authorization Interest Group counts among its related groups.